A senior engineer has joined a company with a large, unfamiliar repository. She has no use for reminders about how loops or classes work. What she lacks is an understanding of how this team does things and why.

The educational insights in Anthropic's learning-output-style plugin, which are short notes of 2-3 key points that Claude is instructed to give before and after writing code, are aimed at that gap. The plugin's README says they focus on:

- specific implementation choices for the user's codebase
- patterns and conventions in the user's code
- trade-offs and design decisions
- codebase-specific details rather than general programming concepts

The last item answers her concern directly. The plugin also brings interactive learning mode, so she should install it only if she accepts being asked to write code and the token cost of its additional instructions.